A vending-machine operator's restocking assistant sends the address of a hosted stock-level server on its first call to Claude. The developer treats that as one-time setup and leaves it out of later calls. He also tries to list the tools he wants beside the address.

Both habits need changing for the MCP connector, the beta Messages API feature for remote Model Context Protocol (MCP) servers. Setup has two parts, and both travel with each request. The `mcp_servers` array holds connection details, meaning URL and authentication. An `mcp_toolset` entry in the `tools` array decides which tools are enabled and how they are configured.

In Python, these arguments go to every `client.beta.messages.create` call:

```python
mcp_servers=[
    {
        "type": "url",
        "url": "https://stock.example.com/sse",
        "name": "stock-levels",
        "authorization_token": "YOUR_TOKEN",
    }
],
tools=[{"type": "mcp_toolset", "mcp_server_name": "stock-levels"}],
betas=["mcp-client-2025-11-20"],
```